**Q: I write plugin hooks for Claude Code and need to track agents across events, teammates included. Which release helped with that, and what exactly did it add?**

Look at Claude Code 2.1.289, released October 3, 2026. It made three additions in this area:

- It added `agent.spawn` for teammates.
- It added one agent id across plugin hook events, so the same agent carries the same id from one event to the next.
- It added idle and waiting states in `$.agent.list()`.

For your tracking problem, the single agent id is what lets a hook match up events that belong to the same agent, and `$.agent.list()` can report an agent as idle or waiting. All three additions arrived together in 2.1.289.